The ZipRecruiter plugin, listed in the Claude marketplace, offers two ways to supply application details. Claude can use the resume and contact info already stored on the user's ZipRecruiter profile, or the user can add the resume and contact info in the conversation. If the job comes with screening questions, Claude walks the user through them.